A 200 response with empty `content`, returned for a Claude API request that set `"compaction": {"type": "summarize"}`, means that no summary could be written. The signed `compaction` block is absent, and `stop_reason` passes along the summarization call's own reason for ending. This is how on-demand compaction, in beta as `compact-2026-09-04`, reports an unsuccessful summary.